**`WebSearchToolResult` through `McpToolListing`: ten `TryPick*` variants (C#, beta)**

`WebSearchToolResult`, `WebFetchToolResult`, `AdvisorToolResult`, `CodeExecutionToolResult`, `BashCodeExecutionToolResult`, `TextEditorCodeExecutionToolResult` and `ToolSearchToolResult` are the seven non-MCP tool-result variants of `BetaContentBlock`, the block union in beta Claude API responses in the Anthropic C# SDK. `McpToolUse`, `McpToolResult` and `McpToolListing` add three variants for MCP. Together they account for ten of the union's 18 variants. Each name completes a narrowing method when it follows `TryPick`, as in `TryPickWebSearchToolResult` or `TryPickMcpToolListing`.